A training center runs forty classroom PCs, and technician Samuel Okoro wants Claude Desktop to pick up its settings from the center's server without any student seeing a browser login.

Claude Desktop's request-headers bootstrap mode does this. A bootstrap server is an HTTPS endpoint that returns the app's configuration. When `bootstrapHeaders` (a JSON object of headers) or `bootstrapHeadersHelper` (an executable that prints such an object) is set and `bootstrapOidc` is not, the app treats the headers as sufficient authentication. It fetches the configuration without prompting anyone to sign in. Samuel therefore sets a headers key next to `bootstrapUrl` and leaves `bootstrapOidc`, the key for a separate identity provider, out of the profile.

One interaction matters when he reads his server logs: if a user is signed in, that user's bearer token replaces any `Authorization` header he configured.